Checking one customer's eligibility for zero data retention (ZDR) on Claude says nothing about any other customer, so the resulting mark applies to that single company. Two practices follow: every request made for the marked customer carries their profile's ID, and that profile isn't reused for a different customer. Reading the mark at a later date means retrieving the profile while sending the `platform-efs-attestation-2026-11-05` beta header. The mark itself lives in the `policy_attestations` field of the Claude user profile.